**Which permission lets someone run a data export or change retention in Claude Enterprise without being an Owner?**

That's the Privacy admin permission on a custom role, set to "Can manage." At that level a member can edit retention periods, run data exports, change sharing settings, and configure geolocation and US-only inference.

"Can view" on Privacy is read-only. It shows data retention settings, export configuration, sharing settings, geolocation settings, and the US-only inference setting, so a viewer can see how exports are configured but can't run one.

Manage comes as a complete set, so a person who can export data can also change retention and the other Privacy settings. The permission works only for members whose role is set to "Custom."